When the API stops accepting a beta value configured on a deployment managed by the Anthropic Terraform provider, the fix is to correct the list and then run `terraform apply -refresh=false`. For a deployment, the `anthropic-beta` header combines three things: `managed-agents-2026-04-01` (always included), the values in the provider's `betas`, and an optional list on the resource itself. A change limited to that last list is applied as an in-place update. It is the `betas` argument of `anthropic_beta_deployment`.